Raj is sizing a container ahead of a company hackathon, when many Claude Code sessions will send traffic through one relay. He wants to bound its memory and needs to know what that does to capacity.

The self-hosted Agent Proxy serves at most 1024 connections at once. `GOMEMLIMIT`, an environment variable with no default, sets the memory limit of the proxy's runtime. When it is set, the proxy serves at most one connection for each 4 MiB of the limit.

```bash
export GOMEMLIMIT=2GiB
```

That value is 2048 MiB, which allows at most 512 connections. Raj expects about 900, so he works backward: `4GiB` is 4096 MiB, which corresponds to 1024 connections. A larger value such as `8GiB` doesn't add connections, because the Agent Proxy's maximum of 1024 still applies.